For people who keep their accounting data in DualEntry and want to work with it while talking to Claude, the Claude marketplace lists a plugin whose pitch reads "Run your books without leaving the conversation." Its three stated actions on that data are searching it, creating it and managing it. The plugin is named DualEntry, and its marketplace page is claude.com/marketplace/plugins/dualentry.